**Experiment plan: an effort sweep for a Go service on Claude Sonnet 5.6**

*Purpose.* A service built with the Go SDK drafts release plans through the Messages API. It is moving to Claude Sonnet 5.6, and the team needs to choose an effort level. Results from the previous model can't be assumed to carry over, because a level might not produce the same amount of thinking on Claude Sonnet 5.6 as on other models.

*Setting under test.* The parameter is `output_config.effort`, which Go and C# write as `OutputConfig.Effort` and which Java and PHP write as `outputConfig.effort`. There are five levels.

*Order of runs.* The first run uses `medium`, the default. A service that previously ran without thinking would begin at `low` instead. The remaining levels follow, with `max` at the end. That level can use many more tokens without a better result, or it can reach the output limit (`MaxTokens` in Go, `max_tokens` in the API) and return no text.

*Measurements.* Each run uses the service's own tasks and records quality, cost, and the number of responses with no text.

*Controlling for timelines.* Release plans include durations, and these need a fixed prompt across runs. Given a task, Claude Sonnet 5.6 usually estimates time as though it will do the work itself. Every test prompt therefore asks for a timeline explicitly and states that the release team does the work.

*Possible extension.* If the results show that hard turns benefit from a higher level than routine ones, the team can change the level mid-conversation with per-message effort. That feature is in beta on supported platforms, so the team confirms its platform first.